**`tool_search_tool_bm25_20251119`**

`tool_search_tool_bm25_20251119` is the tool that Anthropic provides for tool search in the Claude API. Claude uses it to look up an agent's other tools. Turning on tool search takes two steps: add this tool to the tools list, then add `"defer_loading": True` to the definition of each tool that Claude should look up. In Python:

```python
tools = [
    {"type": "tool_search_tool_bm25_20251119", "name": "tool_search_tool_bm25"},
    {
        "name": "create_github_issue",
        "description": "Open an issue in a GitHub repository",
        "input_schema": {
            "type": "object",
            "properties": {"title": {"type": "string"}},
        },
        "defer_loading": True,
    },
]
```

Here `create_github_issue` is the deferred tool.